No platform offers summary-plus-verbatim-tail compaction for Claude as anything beyond a beta, and not every model supports it. A developer planning to use it should check the model list for the chosen platform and add the opt-in, since features that have not yet joined the standard API are reached through beta headers. That mechanism covers experimental features and new model capabilities. For keep-tail compaction on the Messages API the header is `compact-2026-09-04`; on Amazon Bedrock (bedrock-runtime) the beta is sent in the InvokeModel request body.